**I'd like to report key downtime by pairing each failure webhook with the next recovery and subtracting timestamps. Sound?**

Two things break that calculation for organization webhooks (beta, Claude API).

The events don't always pair up. Either one can go missing, so a customer-managed encryption key might produce `external_key.failed` twice in a row, or `external_key.recovered` with no failure event before it.

The timestamps also measure something else. `created_at` is when Anthropic first tried to send the event, not when the key failed or recovered. The difference between two of them is the gap between send attempts. If you store the field anyway, accept fractional seconds, as in `2026-11-20T09:14:07.482913Z`.